Mei builds document tools for a law office and wonders whether it pays to write something more elaborate than a one-line request for a summary. The Claude Cookbook guide "Summarization with Claude" (August 7, 2024) has numbers on this from a recorded run in Promptfoo, an open source LLM evaluation toolkit, using the older Claude 3.5 Sonnet and Claude 3 Haiku. Both models ranked the three prompts in the same order by mean score. The prompt `summarize_long_document` came first, at about 1.48 for Claude 3.5 Sonnet and 1.52 for Claude 3 Haiku. Next was `guided_legal_summary`, at 1.33 and 1.44. The lowest was `basic_summarize`, at 1.09 and 1.42. Each mean covered nine results on notional data, and the figures describe only those two older models.